**Q: Is the GitHub repo something I configure on the agent, like tools? I can't tell where it belongs in the Go SDK for Managed Agents.**

It belongs to the session. Claude Managed Agents mounts a GitHub repository as a session resource, so you pass it in `Resources` when calling `client.Beta.Sessions.New`:

```go
session, err := client.Beta.Sessions.New(ctx, anthropic.BetaSessionNewParams{
    Agent:         anthropic.BetaSessionNewParamsAgentUnion{OfString: anthropic.String(agent.ID)},
    EnvironmentID: environment.ID,
    Resources: []anthropic.BetaSessionNewParamsResourceUnion{
        {
            OfGitHubRepository: &anthropic.BetaManagedAgentsGitHubRepositoryResourceParams{
                URL:                "https://github.com/org/repo",
                MountPath:          anthropic.String("/workspace/repo"),
                AuthorizationToken: "ghp_your_github_token",
            },
        },
    },
})
```

Each slice element is a union, and `OfGitHubRepository` is the repository variant. `URL` and `AuthorizationToken` are plain strings, while `MountPath`, the path where the repository is mounted, is wrapped in `anthropic.String`.